**In our Go service we set `MaxTokens` high on Claude Messages API requests, but replies are usually short. Does the whole allowance get reserved against our output quota?**

No. The output tokens per minute (OTPM) limit is applied in real time and counts only the tokens that the model generates. A request with a large ceiling that produces a 300-token reply consumes 300 tokens of OTPM, so a higher value has no rate limit downside.

The same holds whichever spelling you use: the parameter is `max_tokens` in the API, `MaxTokens` in the Go and C# SDKs, and `maxTokens` in the Java and PHP SDKs. Pick the value based on how long a response you want to permit.